After stopping a VM's Claude coding service, Olek notices that the test command Claude was running is gone, but a database that a session had daemonized earlier is still alive.

Both results follow from how a runner shuts down in a Claude Code self-hosted environment, a public beta on Team and Enterprise plans. The runner is the process that executes cloud sessions, and its graceful shutdown, called a drain, has three steps:

1. It waits up to `--drain-wait-sec` seconds, `0` by default, for running turns to finish.
2. It terminates each session's process tree, including any command Claude was still running.
3. It runs the `post-session` lifecycle hook.

Step 2 doesn't end a process still running after its shell command exited, which describes Olek's database. Destroying the container or VM ends it, so he should run each runner in a fresh one that is destroyed when the process exits.